At an insurance broker, the sales staff use Claude Desktop with Anthropic's models through claude.ai, while the analysts' machines send requests to the company's own inference provider. Hana, the administrator, would rather not maintain two separate lists of manageable settings.

One configuration template (a value-free list of the settings a device management tool can set) can cover both groups. With Developer Mode enabled, she opens **Developer → Export Configuration Template…** and looks at **Settings to include**:

- **Standard Claude Desktop** is for devices that use Anthropic's models through claude.ai.
- **Third-party inference** is for devices that use the organization's inference provider.

Both boxes are selected when the window opens. Because her fleet has both kinds of device, Hana keeps both. An administrator with only one kind can clear the other.